On Claude Sonnet 5, the prompt audit paid off in money and not in quality. The audit removes patterns carried over in system prompts written for an older model, here Claude Sonnet 4.6. In Anthropic's support-desk evaluation of 44 tickets, reported August 8, 2026, it reduced the cost per ticket by 14% for the Claude Sonnet 4.6 to Claude Sonnet 5 migration. The Sonnet accuracy differences were within noise, so the measurement supports a cost claim only.